**An expired or out-of-scope resumption token**

Three situations share one error when you resume a Claude turn: the token has passed its expiry, the request comes from outside the token's scope, or the token is one that the API can't use. The scope problem is solved by resending from within that scope. The other two require carrying on without a token. Resumable Messages, in beta on Claude Platform, signals all three with a 400 response whose `error.details.error_code` is `resumption_token_unusable`.